**Q: Is there an API call to see how far our staff have got in their Claude Academy courses?**

List Academy Enrollments, an endpoint of the beta Claude API, gives you this information:

```
GET /v1/organizations/academy/enrollments
```

It lists the Academy Enrollments of the organization's members. An Academy Enrollment pairs one person with one course: each enrollment shows a single member's progress in a single Claude Academy course. Reading through the list therefore tells you which members are enrolled in which Claude Academy courses and how each of them is progressing.